**Q: I'm an investigator on a device study. If the device causes a problem nobody anticipated, whom do I tell and how fast?**

An unanticipated adverse device effect could be considered a serious adverse event (SAE), according to the FDA clinical protocol template in Anthropic's clinical-trial-protocol skill. For Investigational Device Exemption (IDE) studies, the template quotes 21 CFR 812.150(a)(1): the investigator shall submit a report of any unanticipated adverse device effect occurring during an investigation to both the sponsor and the reviewing Institutional Review Board (IRB). The report is due as soon as possible, but in no event later than 10 working days after the investigator first learns of the effect.